`active-share-change` and `peer-share-state-change` are screen share events in the Zoom Video SDK for Web. `active-share-change` fires when someone starts or stops sharing and reports a `state` of `'Active'` or `'Inactive'`. `peer-share-state-change` fires when a peer's share state changes and reports an `action` of `'Start'` or `'Stop'`. Both payloads include a numeric `userId`.

```typescript
client.on('active-share-change', (payload: {
  state: 'Active' | 'Inactive';
  userId: number;
}) => {});

client.on('peer-share-state-change', (payload: {
  action: 'Start' | 'Stop';
  userId: number;
}) => {});
```